`portfolio-rebalance-review`, a skill in Anthropic's Claude for Financial Advisors plugin, treats its own invocation as the go-ahead to run the review. Once Claude has the household, the skill instructs it not to ask whether to proceed. Claude is told instead to say up front that the review can take a few minutes once portfolio data starts flowing across steps.